`settings_document_limit_exceeded` is an HTTP 400 error in the beta Claude Code Managed Settings API. It means the organization has reached its limit of settings documents, and unused documents count toward that limit. An owner can remove unused documents in claude.ai. Deleting an RBAC Group's settings or clearing the default settings also frees a document, provided nothing else uses it. None of these remedies works once the organization has also reached its settings history limit, the cap on stored versions of its settings documents.